For a car-wash membership app, a developer wants Claude to produce the JSON reply that her Python service sends when a card renewal fails. She wants the shortest path from a class definition to a usable result.

Structured outputs, the Claude Platform feature that makes Claude's answer follow a JSON schema sent with the request, take three steps in the Python SDK. She defines the body as a Pydantic `BaseModel`, calls `client.messages.parse` with that class as `output_format`, and reads `response.parsed_output`.

```python
from pydantic import BaseModel

client = Anthropic()


class Payload(BaseModel):
    message: str


class APIResponse(BaseModel):
    status: str
    data: Payload


response = client.messages.parse(
    model="claude-opus-5-6",
    max_tokens=1024,
    output_format=APIResponse,
    messages=[
        {
            "role": "user",
            "content": "Write an API response: the membership card renewal failed.",
        }
    ],
)

print(response.parsed_output)
```

The call also sets `model` to `claude-opus-5-6` and `max_tokens` to 1024, and the user message says what happened.